**Will cache diagnostics tell me if it was my tools or my system prompt?**

New to this. My prompt cache misses sometimes, and I suspect my code shuffles the tool list between calls. Can the beta Messages API point at the culprit?

**Answer:** It can. When your request supplies `diagnostics`, the response's `diagnostics.cache_miss_reason` explains why the cache could not fully reuse the prefix of the previous request, which `diagnostics.previous_message_id` identifies. Three of the possible reasons name a request parameter:

- `BetaCacheMissModelChanged`: the `model` or the `speed` differs from the previous request's.
- `BetaCacheMissSystemChanged`: the `system` value differs.
- `BetaCacheMissToolsChanged`: the `tools` differ, for example because tools were added, removed, or reordered.

Your shuffling theory fits the third one, since reordering is enough to make `tools` differ. Note also that a change to `speed` is reported under the model-changed reason.